A group, an artifact and a version are the three values that bring the Claude API's Java client library into a build. In a Maven `pom.xml` they form one element:

```xml
<dependency>
  <groupId>com.anthropic</groupId>
  <artifactId>anthropic-java</artifactId>
  <version>3.27.0</version>
</dependency>
```

Gradle joins them with colons, as `implementation("com.anthropic:anthropic-java:3.27.0")`, with `mavenCentral()` listed under `repositories`. The library these values point to is the Anthropic Java SDK. Since 3.27.0 is the release used in the Claude API quickstart, check Maven Central to learn which version is current.